**403 in Claude Code and the Claude Agent SDK**

A 403 is the Claude API's status for `permission_error`, which generally means the API key lacks permission to use the specified resource. Claude Code and the Claude Agent SDK have one more known trigger: continuing a conversation from another organization can cause it. When either tool returns a 403 on a continued conversation, consider which organization that conversation came from.